A team that wants to deploy the merchant agent from Anthropic's anthropics/commerce-agents repository, the Claude-based agent that staff use to run a back office, can take most of the `merchant_agent` package unchanged. Two jobs are left to the deployment. One is implementing the backend interface that carries the reads and the staged changes; the other is constructing the configuration object that carries settings such as guardrail limits and approval. The interface to implement is `MerchantBackend`, and the object to construct is a `MerchantAgentConfig`.